During a review, a platform lead named Oksana asks whether a Claude Code session could reach the production database subnet through the self-hosted Agent Proxy. The question is fair, because the proxy does connect to private address ranges.

Her team should block new connections from the proxy to ranges that sessions have no use for. Typical candidates are:

* the cluster's control plane
* admin and production networks
* the runners' own network
* the cloud or platform metadata address, if it isn't link-local

The metadata address has an exception: it stays open when the proxy's cloud identity needs it. The rules must also leave the proxy's outbound paths and its cloud credentials endpoint reachable. Oksana should check her Claude Tag bundles for broad domains as well.